When the model behind a Claude Code prompt hook or agent hook has to see the details of the event it is evaluating, the prompt text needs a spot for the hook input JSON. Writing `$ARGUMENTS` in the `prompt` field marks that spot. The opposite need also comes up, for example a price that must appear exactly as written. For that, put a backslash in front: `\$1.00` comes out as the literal text `$1.00`.